**Pasted and attached images in Claude Code 2.1.275**

Pasted and attached images are handled differently from Claude Code 2.1.275 onward. They are now saved in a place where Claude can open them as files, and opening them does not bring up a permission prompt. The changelog states that the improvement includes Desktop and VS Code.